# Decision guide: long-running sessions on the Claude Agent SDK for TypeScript

Sessions that stay open for hours raise questions about context, memory, usage and policy. Each question below depends on the SDK version.

**Does the session need the full 1M before compacting?** Auto-compact is the automatic compaction of a conversation as it grows. Version 0.3.334 changed its per-model default to near 400K on most current 1M models. At that release the change was still rolling out, and it was already on with third-party providers. If near 400K suits the work, leave the default alone. If you want to keep 1M, set that model's `autoCompactWindow` under `modelSettings`.

**Will many sessions sit idle?** Use version 0.3.329 or later. That release improved idle memory use: after 30 seconds idle, a session releases large tool result data that no model request reads. The exception is Remote Control. While it is on, the data is not released, so don't plan on the saving for those sessions.

**Do you display how close a session is to its rate limits?** The `get_usage` response has rate-limit windows and `model_scoped` rows. Version 0.3.335 added `utilization_precise` to both, holding the same percentage to one decimal place. It is present only when the server sends it, so write the display to work without it.

**Does the host run on Windows and call `resolveSettings()`?** Version 0.3.328 changed the function to re-read registry policy every 6 hours while none is set. The earlier interval was 30 minutes.